**Q: Our self-hosted Claude apps gateway is showing a developer a spend limit message in Claude Code. She says she barely used it. Will it clear by itself?**

The message means spending reached a cap you configured on the gateway, and that cap can be either her personal one or one shared with others. Light personal use is therefore consistent with hitting a shared cap.

The gateway keeps blocking her requests until one of two things happens: you raise the cap, or the cap resets. The reset route works only when the cap is above $0, so a cap set to $0 needs you to increase it before she can continue.